**What exactly is Shop Pay, and why would I hook it up to Claude Duet?**

Shop Pay is Shopify's wallet. Once you connect it to Claude Duet, Claude Duet can pay for purchases on your behalf, as long as you approve them. Say you ask Claude Duet to order more shipping labels. It can find the item, ask you to approve the purchase, and then pay through Shop Pay once you've approved it.

Check your eligibility first. Claude Duet is a research preview for Pro and Max plans in the US, and Shop Pay is available only there. For now, Claude, Cowork, and Claude Code don't offer it.